**A bakery site that looks like every other site**

Priya runs a small bakery and wants a web page that customers will remember, but every draft she gets looks interchangeable. The frontend-design skill, shown as an example in Anthropic's November 19, 2025 article "How to create Skills: Key steps, limitations, and examples", addresses this. A skill is a set of custom instructions, written in a SKILL.md file, that extends Claude's capabilities for a specific task.

The skill instructs Claude to understand the context before writing code and to commit to a bold aesthetic direction. It names four things to consider. Purpose asks what problem the interface solves and who uses it. Tone sets the aesthetic flavor. Constraints are technical requirements such as framework, performance and accessibility. Differentiation asks for the one thing someone will remember about the result.